**A lost location pin, or a 400 error, after switching models**

Two outcomes are possible when a Claude Managed Agents (beta) agent pinned to an inference location gets a new model without the pin in the request. Ordinarily the agent just loses the pin. When it lists other agents that share that pin, the update fails with a 400 error. Resending the pin in the `model` object avoids both results. The setting is `inference_geo`, spelled `inferenceGeo` in Java and PHP and `InferenceGeo` in C# and Go.